Two vendors integrating their products found that their MCP implementations disagree about one step in the life of a background job. Hiro, the developer caught between them, keeps a patch that papers over the difference and wonders whether anyone will settle such questions.

The matter falls to the MCP Tasks and Events Working Group, which owns Tasks, the `io.modelcontextprotocol/tasks` extension for durable asynchronous execution. Among the group's success criteria is that lifecycle ambiguities and conformance gaps standing in the way of Tasks stabilization get resolved or explicitly dispositioned. The criterion is met either way, so a fix is not the only outcome; an explicit disposition also counts. It covers the issues that block stabilization. Hiro's disagreement is the sort of implementation feedback the group gathers, and technical design within its scope is decided by working group consensus.